**Unloaded configuration and SSH failures in Claude Desktop**

When the configuration that comes from the Enterprise Admin Console or from a bootstrap server hasn't loaded, Claude Desktop can make an SSH connection with its built-in client. That fails for a host that requires the OpenSSH client on the device. The user then sees a card titled "Check your network or VPN and try again, or quit and reopen Claude" and should do what it says.